The replace rule for a `failed` result on the Claude Messages API covers async tool calls, which are slow calls answered first with `status: "running"`, that get ended early. The application looks at the call's last result in `messages`. If no response from Claude comes after it, the `failed` result takes its place and isn't added as a second result. When the block being overwritten is a progress update, meaning a running result that carried partial output, that output has to be copied into the new `content`. Otherwise it's lost.